Mastering an incorrect card leaves a student worse off than having no card at all, one study tool argues. It therefore tells students to check any card that came from the model's knowledge, with no pasted material behind it, since its rule and cited cases or statutes are AI-generated and unverified. Their own outline, their casebook, or Westlaw or CourtListener as research tools can serve for that check before memorization begins. The warning is the citation check in the law-student flashcards skill of anthropics/claude-for-legal.